`activity_id` states which operation an Entity Management event reports in Open Cybersecurity Schema Framework (OCSF) 1.6.0. For an Anthropic Compliance API `org_security_control_attestation_updated` activity, it comes from `action`: `attested` gives `1` (Create), `changed` and `renewed` each give `3` (Update), `cleared` gives `4` (Delete), and `lapsed` gives `11` (Deactivate). Since the two Update actions share a number, the mapping also copies `action` unchanged to `unmapped.action`, where the difference survives.